**`background: true`, Ctrl+F and plugin settings in Claude Code 2.1.49**

`background: true` is a setting that agent definitions support as of Claude Code 2.1.49, and it makes the agent always run as a background task.

```yaml
background: true
```

The same release added the Ctrl+F keybinding to kill background agents, with two-press confirmation. It also let plugins ship a `settings.json` for default configuration.